**Task Delegation**

Task Delegation is the component of Delegation that assigns the work. In Claude Academy's AI Fluency for Creative Work course it is the last of three steps. It comes only after Problem Awareness, being clear on the problem you are actually solving, and Platform Awareness, understanding the tool you might hand work to. The course asks learners to practice the sequence on a real project.